Claude Code on the web, the Anthropic feature now called cloud sessions, runs every Claude Code task in an isolated sandbox environment. The sandbox has two kinds of restriction: one on the network and one on the filesystem. Anthropic described this design under the heading "Security-first cloud execution" when it announced the feature on October 20, 2025.